Full error coverage in the Claude C# SDK takes three catch clauses. Client timeouts and mid-stream connection drops use .NET's own types, and the rest falls under `AnthropicException`. `SendRequest()` stands for the application's API call:

```csharp
try { SendRequest(); }
catch (Anthropic.Exceptions.AnthropicException) { }
catch (System.Threading.Tasks.TaskCanceledException) { /* client timeout */ }
catch (System.IO.IOException) { /* dropped mid-stream */ }
```

For narrower handling, a connection failure before the response maps to `AnthropicIOException`, a stream's error event to `AnthropicSseException`, and an error response to `AnthropicApiException`. The last two together are caught by `AnthropicServiceException`.